**I noticed a "Verified" label on the Windsor.ai for Finance plugin. I take that to mean Anthropic has confirmed who the developer is. Have I got that right?**

Yes. Windsor.ai for Finance has the Verified developer tier in the Claude marketplace, and Verified plugins come from developers whose identity Anthropic has verified. The developer in this case is Windsor.ai, which made the plugin. The label, as defined there, concerns the identity of the developer. The same listing files the plugin under three categories, namely Finance, APIs and Finances, and describes it as a way to report on payments, subscriptions and accounting from Claude.